**Async tools: the two features marked "not available"**

Async tools on the Claude Messages API let an application answer a slow custom tool call with `status: "running"` (a running result) and deliver a further result afterward (a late result). Two features don't work with them. Batch processing gives an `errored` result to any request that holds the wait tool or a tool result `status`. Compaction on demand, which the `compaction` parameter requests, returns a 400 error while `messages` includes a running result or a late result. That error continues after the last call has ended.